An on-call engineer runs the quarterly data refresh for the plan's fraud screening, and one federal download returns a 404 "not found" error, although it worked last quarter.

According to REFERENCE-DATA.md, the reference guide of the fraud-detection skill in anthropics/healthcare, a 404 on a federal fetch means the filename pattern shifted. NCCI, PFS and AOC (add-on code) files do this every few quarters.

The fix has two steps. First, find the current filename by searching `data.cms.gov` or the dataset's CMS landing page, such as `cms.gov/medicare/payment/fee-schedules/physician`. Second, bump the URL template in `SOURCES`, the per-source definitions in `scripts/fetch-reference.js`. The `ingest` spec should be left unchanged unless the shape of the file changed too, so a simple rename calls for editing only the URL.